**Account links and direct messages after a Claude Tag disconnect**

The account link, which joins a member's Slack account to their Claude account, determines how long direct messages survive after a workspace is disconnected from Claude Tag. One-to-one direct messages from members who have connected a Claude account run on the member's own account, so they keep working until the data deletion removes the link. A member who reconnects their account afterward can use direct messages again while the Slack app stays installed.